The workspace list of an `include` or `exclude` telemetry destination in the Claude API is not part of the destination object. A telemetry destination is an OpenTelemetry destination registered through the beta Telemetry Destinations endpoints, and `include` and `exclude` are two of the three variants of its workspace coverage. A caller who wants to read the list does so by listing the destination's workspaces:

```
GET /v1/organizations/telemetry_destinations/{destination_id}/workspaces
```